A freelance developer keeps a hand-edited table that maps each customer's Model Context Protocol (MCP) server to its login service, and the table keeps going stale. He would prefer that his client ask each server directly.

The discovery flow in MCP proposal SEP-985 (created 2025-07-16) starts that way:

1. The client attempts the MCP request without a token.
2. On a 401 Unauthorized, it checks for a `WWW-Authenticate` header.
3. If the header is present and includes the `resource_metadata` parameter, the client extracts that URL and sends a GET to it.

The response is the protected resource metadata, which contains the authorization server URL he had been recording manually. If the header or the parameter is missing, the client instead requests `/.well-known/oauth-protected-resource`. SEP-985 is Final and does not reflect later protocol changes, so he verifies the steps against the current MCP specification.